**Q: We run Claude Code through Amazon Bedrock. I assume the admin setting that limits effort won't reach us there. Is that right?**

No, it does reach you. The setting is `maxEffortLevel`, which lets admins cap the effort level in Claude Code, and Anthropic's changelog says that it applies on every provider. Amazon Bedrock is named explicitly, along with Google Cloud and Microsoft Foundry.

A team on Bedrock therefore uses the same setting as a team on either of those other providers. Put `maxEffortLevel` at the top level of your Claude Code settings, or set it per model under `modelSettings`. Your users can still select an effort level below the cap.